**Q: I coordinate my first study and it's finishing on schedule. What does a normal close-out involve in Anthropic's clinical-trial-protocol skill?**

The clinical-trial-protocol skill in the anthropics/healthcare GitHub repository treats this as study closure at planned completion, described separately from early termination in protocol Section 10.2, Study Discontinuation and Closure. It lists eight items:

- The last participant completes the last visit.
- All data are collected and entered.
- All queries are resolved.
- The database is locked.
- The statistical analysis is performed.
- The final study report is prepared.
- Close-out visits take place at all sites.
- Study records are archived.